Users waiting on a Claude 4 or later model can be shown a short line about what it is working on while it thinks. A Claude API request gets these lines, instead of the thinking summary, when three conditions hold: it streams, it sends the `thinking-display-titles-2026-12-01` beta header, and it includes this setting:

```json
"thinking": { "display": "titles" }
```

Anthropic launched the feature in beta on December 21, 2026, under the name thinking titles.